# Timeline: A Plugin Settings File from README to Notification

This sequence follows one settings file through the stages covered by the plugin-settings skill, which belongs to the plugin-dev plugin in anthropics/claude-plugins-official. The file is `.claude/plugin-name.local.md`, a Claude Code plugin's per-project file of YAML frontmatter (fields between `---` lines) and a markdown body.

**Stage 1: the author documents it.** The skill recommends a template in the plugin's README, under a Configuration heading. Its sample asks users to create `.claude/my-plugin.local.md` with `enabled: true`, `mode: standard` and `max_retries: 3`, and adds a note to restart Claude Code after creating or editing the file.

**Stage 2: the file is created.** Users can work from that template, or a plugin command can do the job. In the skill's five steps, the command asks for configuration preferences, creates `.claude/my-plugin.local.md` with YAML frontmatter, sets values from the user's input, says that the settings are saved, and ends with a reminder to restart Claude Code for hooks to recognize the changes.

**Stage 3: the user restarts.** The skill states that settings changes require a restart and that hooks cannot be hot-swapped within a session. After saving the file, the user exits Claude Code and runs `claude` or `cc`.

**Stage 4: a hook uses the values.** In the skill's agent state pattern, where the file describes an agent and its coordinator, a hook takes `agent_name` and `coordinator_session` from the frontmatter with `grep` and `sed`, then notifies the coordinator with `tmux send-keys`. `STATE_FILE` holds the file's path:

```bash
FRONTMATTER=$(sed -n '/^---$/,/^---$/{ /^---$/d; p; }' "$STATE_FILE")
AGENT_NAME=$(echo "$FRONTMATTER" | grep '^agent_name:' | sed 's/agent_name: *//')
COORDINATOR=$(echo "$FRONTMATTER" | grep '^coordinator_session:' | sed 's/coordinator_session: *//')

tmux send-keys -t "$COORDINATOR" "Agent $AGENT_NAME completed task" Enter
```